**How to measure the token usage of one workflow run**

In Claude Managed Agents (beta, header `managed-agents-2026-04-01`), a workflow run is the execution of a program that an agent writes to coordinate many agents, each working in a session thread. The run has no separate price, and its tokens are billed at each model's rates like the rest of the session's tokens. To see what one run consumed, add up its threads.

1. List the session's threads.
2. Take `next_page` from each response and send it back as `page`. Stop when `next_page` is `null` or missing (`None` in the Python SDK, `""` in Go).
3. Keep only the threads whose `workflow_run_id` matches the run.
4. Skip any thread that has no `usage`.
5. Sum the token counts in `usage` for the threads that remain.

This procedure works after a run has finished. Archived threads, whose status is `terminated`, still appear in the list, so they are counted.

Threads also carry `list_cost`, and summing that field looks like a shortcut. The result has two gaps: session runtime is not included, and every thread's figure was rounded on its own before you added it.

Don't put the calculation in a loop to watch progress. Requests that retrieve or list the session, its threads and their events count toward the read limit for Managed Agents endpoints. For following a run while it works, use the session's event stream.